Auto mode in Claude Code depends on the server's checks from February 16, 2027. In a session without them, you approve the actions auto mode would check, or Claude Code denies them. Affected sessions include those that use a non-Claude model, which Anthropic doesn't support; those behind a gateway that doesn't forward what the checks need, such as the `anthropic-beta` header and the `safeguards` body field; and those in a region that doesn't have the checks yet.